`project_id` is the field that carries a claude.ai project's ID in two Claude Enterprise Analytics API operations, and the value can be used with the beta project tag endpoints. Get Chat Project Usage covers classic projects, and this request covers the new projects experience:

```
GET /v1/organizations/analytics/projects
```

Results list projects with activity in the requested period, which means chat activity for classic projects. The Analytics API must be turned on, and the `read:analytics` scope is required.